**On-call runbook: a Managed Agents job on a self-hosted sandbox has stopped making progress**

Use this runbook when a Claude Managed Agents session runs in a self-hosted sandbox, where a worker on your own host claims the session's work items, and the job has gone quiet. Begin with the latest `session.status_idle` event and read its `stop_reason.type`.

1. **`requires_action` with a call pending.** Look for an unanswered `agent.tool_use` or `agent.mcp_tool_use` whose `evaluated_permission` is `ask`, or an unanswered `agent.custom_tool_use`. If one exists, the agent is waiting on your client. Send the `user.tool_confirmation` or `user.custom_tool_result`, and keep the stream loop running.

2. **`requires_action` with no call pending.** The worker failed the work item that it had claimed. The typical cause is a memory-store mount error, and it is logged only on the worker host, so read the logs there. Report the failure, repair the host, then re-queue the work with an interrupt (TypeScript SDK):

```ts
await client.beta.sessions.events.send(session.id, {
  events: [{ type: 'user.interrupt' }],
})
```

   A client that answers every `requires_action` with `continue` will hang here indefinitely, so add a check for pending calls.

3. **`retries_exhausted`.** This failure is terminal. Exit the loop and call `client.beta.sessions.retrieve(session.id)` to read the error state.

4. **`budget_reached`.** The session paused at its spend cap. The interrupt from step 2 will not help, because no event resumes a session in this state. Raise, otherwise change, or remove the session's `budget`, or close out the job as finished.